`effective.list`, on the beta `spend_limits` namespace of the Anthropic Python SDK, yields each Claude Enterprise member's effective monthly limit and period-to-date spend. The client reads the Enterprise Admin API key from `ANTHROPIC_API_KEY`.

```python
client = anthropic.Anthropic()

for effective_limit in client.beta.organization.spend_limits.effective.list(limit=20):
    scope = effective_limit.scope
    if scope.type == "user":
        amount = effective_limit.amount or "unlimited"
        print(f"{scope.user_id}: {effective_limit.period_to_date_spend} of {amount}")
```

The loop checks that `scope.type` is `"user"` before reading `scope.user_id`, and it prints "unlimited" when `amount` is null.